Drift is the term for changes made to managed resources outside Terraform. For resources under the Anthropic Terraform provider (`anthropics/anthropic`), you catch it with two commands that run on one shared schedule:

```bash
terraform plan
terraform plan -refresh-only
```

The regular plan is the main drift check, and the `-refresh-only` plan should accompany it on that same schedule.